**Q: I build on Appwrite and use Claude Code. Someone told me the Appwrite plugin in Claude's marketplace is only an MCP server hookup. Is that all it is?**

No, the MCP part is one of three things it brings. The Appwrite plugin, listed in the Claude plugin marketplace on claude.com, is a package of Appwrite tools made for Claude Code. Its listing names three kinds of content. The first is SDK skills, meaning skills for Appwrite's software development kits. The second is Appwrite MCP servers, and the hosted Appwrite MCP server is among them. The third is deployment commands. So your contact was right that the plugin includes MCP servers, but the SDK skills and the deployment commands come with it as well.